**How do we move a user profile to a different Anthropic organization?**

*Our client restructured. With a new link, the Verification Portal says "This partner profile is already linked to a different organization". Can I override it?*

A new link won't replace the existing connection. Each user profile links to a single Anthropic organization, so the portal declines while the earlier link stands. To move it:

1. An admin or owner of the currently linked organization opens **Linked accounts** in the Verification Portal and unlinks the profile.
2. You create a new enrollment link and send it to the end customer.
3. An admin or owner of the new organization opens it and links the profile.